"Which of these can I treat as settled?" asks the developer of a city orchestra's internal usage portal, looking at a list of every place where staff use Claude. She wants to pull session transcripts from each one and label the portal's tabs honestly.

The Compliance API returns Claude Enterprise transcripts through local session endpoints (users' machines and Claude add-ins) and remote session endpoints (the cloud), and support comes in two tiers.

| Tier | Sessions |
| --- | --- |
| Stable | Cowork, Claude Code, Claude for Microsoft 365 |
| Beta | Claude Science; the Claude add-ins for Google Docs, Google Sheets, and Google Slides; Claude in Chrome; Claude Tag; the new projects experience |

The Microsoft 365 tab therefore rests on stable support, while the Google Sheets tab needs a beta label, although both concern office documents.